On a remote building site with patchy signal, a foreman's tablet asks Claude for a scaffolding inspection checklist. One morning the list ended at item six of twelve, and the app filed it as finished.

A stream from the Claude API can be interrupted, and the application may then hold only incomplete content. It has to handle such partial responses instead of assuming that whatever arrived is the whole reply. One marker helps: `message_stop` fires once, at the end of a message. In the TypeScript SDK the app can record whether it saw that event:

```typescript
let text = "";
let complete = false;
try {
  for await (const event of stream) {
    if (event.type === "content_block_delta" && event.delta.type === "text_delta") {
      text += event.delta.text;
    }
    if (event.type === "message_stop") complete = true;
  }
} finally {
  saveChecklist(text, complete); // the app's own function
}
```

A checklist saved with `complete` false is labelled unfinished and offered for regeneration.